A fleet dispatch agent receives road-closure alerts at unpredictable moments. Its code pushes each alert into the conversation the instant it arrives, as a `role: "system"` message, the Claude API's way of giving operator instructions mid-conversation on models that accept them. Some requests succeed and others return a 400 error.

Timing explains the difference. A mid-conversation system message goes after the newest user message, and that includes a user message holding tool results, such as the output of a route lookup. When Claude's own turn is the last item in the conversation, the system message has to wait until the next user message is in place. A request that breaks the placement rules gets a 400 error.

The dispatcher can hold each alert in a queue, add the next user message or tool results first, and then append the alert behind it.